**Q: Where does the notice end up after `/legal-hold --issue` in claude-for-legal, and is there a written trail?**

The litigation-legal plugin's `/legal-hold` skill creates the notice through the `docx` skill and saves it in the matter's folder, where `[slug]` is the matter's identifier:

```
~/.claude/plugins/config/claude-for-legal/litigation-legal/matters/[slug]/legal-hold-v1.docx
```

It also appends an entry to `history.md` in the same folder, recording the custodians who were put on hold, a one-line summary of the scope and the next refresh date:

```
## [YYYY-MM-DD] — Legal hold issued

Hold issued to [N] custodians: [list].
Scope: [one-line summary].
Next refresh: [YYYY-MM-DD (default issued + 6 months)].
```

The skill's instructions call for showing the user the draft notice and confirming before anything is written.